**I'm new to all this and saw "AMOS" mentioned with PayPal and Claude. What is it, and who uses it?**

AMOS stands for Account Management Operating System. It is an AI-powered analytics platform built on Claude, and PayPal's account management teams are its users. According to PayPal's Claude case study on claude.com, those teams turn to AMOS for portfolio insights, merchant health diagnostics, and pipeline intelligence, which arrive in minutes instead of days. AMOS takes the place of manual dashboarding by giving account managers conversational access to live data.